A QA engineer, Ingrid, installed a linting helper from her team's plugin catalog. It's noisy this week, so she wants to silence it without removing it.

In Claude Code, a plugin installed from a marketplace you added has an id ending in `@<marketplace>`. The `<name>` before the `@` is the plugin's entry name in that marketplace's `marketplace.json`. The on/off switch is a `true` or `false` value for that id under `enabledPlugins` in a settings file.

Suppose the entry name is `lint-helper` and the marketplace is `team-tools`. Ingrid writes:

```json
{
  "enabledPlugins": {
    "lint-helper@team-tools": false
  }
}
```

Setting the value back to `true` turns it on again. She can confirm the exact id with `claude plugin list --json`. Because she made the change outside the `/plugin` panel, she runs `/reload-plugins` or starts a new session.